**Q: How does the `incident-investigate` skill keep Claude from relying on evidence that's out of date?**

Its checklist, in Anthropic's claude-tag-oncall plugin, gives two short rules. For any data feed, read the newest point's timestamp first, and treat a stalled feed as a finding, never as "looks fine". For a change that has been blamed for an incident, confirm that the symptom is still present before naming that change as the live cause.

Both are summaries. The full rules sit under "Digging deeper" in the skill itself, where they are titled "Confirm evidence is current before citing it" and "A blame verdict names what started it, not what is happening now".